A secure sandboxed computing environment is where Claude runs its Skills, the packaged work approaches that it loads when a task matches. That is why plan access alone does not make them usable. Someone on Free, Pro, Max, Ultra, Team or Enterprise has Skills included, yet one switch still has to be on before they work: Code execution and file creation.